**`E: Unable to locate package claude-desktop`**

`E: Unable to locate package claude-desktop` is the error from `sudo apt install claude-desktop` when apt didn't find the repository added for the Claude desktop app on Linux (beta). One cause is a skipped refresh: `apt install` on its own doesn't see a repository that was added after the last `apt update`. Refresh the package lists once the repository is added, then install:

```bash
sudo apt update
sudo apt install claude-desktop
```